**Expressing a $25 limit on a deployment**

A $25 limit for a deployment in the Claude Managed Agents beta is written as `"2500"`, because the amount is given in cents and as a string. The same rule makes `"500"` equal to $5. The value sits under `max_list_cost` together with the currency:

```json
{"type": "limit", "max_list_cost": {"amount": "2500", "currency": "USD"}}
```

On the Claude API's deployment object, this structure is the `budget` field.